`s3.amazonaws.com`, the service principal for Amazon S3, may call `s3:PutObject` under `inventory/` and `safeguards-data/inventory/` in a customer-held Enterprise Frontier Safeguards (EFS) bucket, so that it can deliver inventory reports. Anthropic's CloudFormation template attaches these conditions, tying the write to the bucket's account and ARN:

```yaml
Condition:
  StringEquals:
    aws:SourceAccount:
      Ref: AWS::AccountId
    s3:x-amz-acl: bucket-owner-full-control
  ArnLike:
    aws:SourceArn: {"Fn::Sub": "${RetentionBucket.Arn}"}
```

Anthropic's maintenance role may list those two prefixes and read the delivered reports with `s3:GetObject`.